**Q: A design doc I inherited says scheduled deployments can't be used because we're on Claude Platform on AWS. Should I trust it?**

That statement is out of date, and the doc was probably written before mid-October 2026. Scheduled deployments, a feature of Claude Managed Agents, became available on Claude Platform on AWS on October 14, 2026. Being on Claude Platform on AWS therefore no longer rules them out. That release named Claude Platform on AWS specifically, so confirm that this is the platform your team uses before you revise the design around Managed Agents scheduled deployments.